**Q: We've scored our agent on a test set. What decisions can those scores support?**

Anthropic's guide "The AI investment firm" names three uses for these scored tests, which it calls evals and which a team builds from its real work for each core process. Evals show an investment firm when an agent can be trusted with more. They also show which model should run a task. The third use comes up at release time: when a new model comes out, the same evals show whether it is ready to adopt.